**List of platforms with Claude strict tool use? Need it for a vendor comparison.**

Seven platforms offer strict tool use, the feature where `strict: true` on a tool definition holds Claude's tool inputs to your JSON Schema. On each of them it is available through the Messages API:

- Claude API
- Amazon Bedrock
- Amazon Bedrock (bedrock-runtime)
- Claude Platform on AWS
- Microsoft Foundry
- Claude Models on Google Cloud (Anthropic managed)
- Claude Models on Google Cloud (Google managed)

Google Cloud appears twice because the Anthropic-managed and Google-managed versions both support it. The status is stable on all seven, and the Messages API offers the feature for all models.